A Zoom meeting bot that joins with an On-Behalf-Of (OBF) token depends on its authorizing user already being in the meeting, so it needs a way to recognize that particular failure and retry. Error codes specific to OBF tokens serve this purpose, such as the one below, returned when the bot arrives first:

```javascript
// SDK v6.6.10+ returns specific error code
// MEETING_FAIL_AUTHORIZED_USER_NOT_INMEETING
```

According to the timeline in the Zoom plugin's Meeting SDK bot authentication guide (Anthropic's knowledge-work-plugins repository), these codes arrived in November 2025 with Zoom Meeting SDK v6.6.10.